The `createStream()` method is the Anthropic PHP SDK's entry point for Server-Sent Events (SSE) streaming from the Claude API. It is called on `$client->messages` with the named parameters `maxTokens`, `messages` and `model`. A `foreach` loop consumes the returned stream, and `$event->type` gives the kind of each event. Events arrive incrementally only if the HTTP client returns the body incrementally, which the SDK arranges automatically when Guzzle is the discovered client.

```php
use Anthropic\Messages\Model;

$client = new Client();

$stream = $client->messages->createStream(
    maxTokens: 1024,
    messages: [['role' => 'user', 'content' => 'Hello, Claude']],
    model: Model::CLAUDE_OPUS_5_6,
);

foreach ($stream as $event) {
    echo $event->type . PHP_EOL;
}
```